**Adding error handling around our project tag lookups. Which errors are specific to that call, and where do I read them?**

Get Project Tags, the Claude Admin API endpoint `GET /v1/organizations/apps/projects/{claude_project_id}/tags`, has two specific error codes. Each appears in the response body as the value of `error.details.error_code`:

- `cmek_key_disabled` comes with HTTP status 400.
- `sandbox_egress_restricted` comes with HTTP status 403.

Keep a fallback branch as well, because the endpoint can also return the general HTTP errors. You'll want a case for `404` too, which is the response when the `anthropic-beta: ce-project-tags-2026-10-09` header is missing or the organization doesn't have access to project tags. The feature is in beta for eligible Claude Enterprise organizations.